**The find-fix-verify loop in Apollo Research's auto mode engagement**

A find-fix-verify loop was the structure of Apollo Research's red-teaming engagement on Claude Code's auto mode, the mode where a classifier reviews each tool call. Apollo, a UK-based AI safety startup, shared a set of attacks that had succeeded, together with recommendations for strengthening auto mode. Anthropic then hardened the classifier against those attacks. It did so primarily by supplying more context about the environment the classifier protects: repository visibility, git state, and data-handling rules.